Sometimes a point that looks like a single argument in a brief turns out, on inspection, to be two separate arguments. In that case it should become two sections, so that no section has to carry more than one argument. This one-argument-per-section rule is among the drafting instructions in brief-section-drafter, a skill that Anthropic publishes in the litigation-legal plugin of its claude-for-legal repository for writing first drafts of brief sections.